Once a week, a newsroom's tooling team wants a report counting the stored logins that its research agents have available, grouped by the container they sit in. The report script should hold the smallest set of permissions that works.

Two read actions in AWS IAM cover it on Claude Platform on AWS, where credentials live in vaults. `aws-external-anthropic:ListVaults` authorizes `GET /v1/vaults`, which gives the script the vaults to iterate over. `aws-external-anthropic:GetVault` authorizes the three reads within a vault:

```text
GET /v1/vaults/{id}
GET /v1/vaults/{id}/credentials
GET /v1/vaults/{id}/credentials/{id}
```

Listing a vault's credentials therefore falls under `GetVault`, not `ListVaults`. The script can count and describe credentials without seeing the secrets, since secret fields are write-only and `GetVault` never returns them.